**Q: A legacy function of ours does `data["..."]` lookups and expects an ordinary dict. How do I feed it a Claude message from Python?**

Call `to_dict()` on the message first. The Anthropic Python SDK returns a Pydantic model from `client.messages.create()`, and `message.to_dict()` converts that into a plain Python dictionary:

```python
message = client.messages.create(
    model="claude-opus-5-6",
    max_tokens=1024,
    messages=[{"role": "user", "content": "Name three rivers."}],
)
data = message.to_dict()
legacy_handler(data)  # your existing function
```

You don't have to copy fields across by hand. The neighboring helper, `message.to_json()`, does a different job: it serializes the model as JSON. For code that wants a `dict`, `to_dict()` is the method to use.